Setting up a new dataset in Timebase Historian can include its retention, and adding new tags can include each tag's data type, description and units. An existing tag's details may also need changing later. These tasks, which create datasets and add or edit the tags in this time series historian, are assigned in the Timebase Historian plugin on the Claude marketplace to the skill named `manage-tags`.